A paralegal once told Claude to answer briefly and to use British spelling everywhere. After bringing her chats to a new laptop from a zip file, she finds that those standing preferences are no longer saved in the app.

In Claude Desktop on third-party (3P), an export saves a user's data to a zip file for import on another device, but it doesn't move **Instructions for Claude**. She has to copy the text by hand. On the old device she opens **Settings > Your Claude**, copies the text, and enters it on the new device.

If the old device runs a version before Claude Desktop 19.9903.0, the text is in two places: **Instructions for Claude** under **Settings > Appearance**, and **Global instructions** under **Settings > Cowork**. Her data stays on the old device, so she should keep it until the text is copied.